"Will this work with the model vendors we already use?" asks Dana, an engineering lead at a retail company. One of her teams calls Gemini, another uses Bedrock, and a third prefers Ollama. Before adopting a new framework she needs to know how wide its coverage is. The Pixeltable plugin, listed in the Claude marketplace for building multimodal AI applications, covers integrations with 25+ AI providers. The ones it names are OpenAI, Anthropic, Gemini, Groq, Bedrock, Together, Fireworks and Ollama, so all three of her teams' choices appear on the list. To connect one, a developer on her team types the plugin's `/add-provider` slash command, which walks through wiring up a supported provider as a computed column in a Pixeltable table.